**The `claude` command and the "Code" tab**

`claude` is the terminal command that starts a Claude Code session. The "Code" tab in Claude Desktop is the other entry point: opening that tab starts a Claude Code session in the desktop app. Once a session is running from either place, you can type `/model` to choose a different Claude model from an interactive menu.

```bash
claude
```